An accounts clerk gets a daily pile of mixed files: invoices, receipts, and purchase orders. Some arrive as one long PDF with several parts bundled together. She sorts and separates them by hand and wonders whether Claude could take on that step.

Two LlamaParse capabilities match her two chores. LlamaParse can classify documents into known types, which answers the question of what kind of file each one is. It can also split document pages into individual pre-defined sections, which addresses the bundled PDFs. The wording of the Claude marketplace listing matters here: the types are "known" and the sections are "pre-defined."

The LlamaParse plugin connects Claude to the service and includes tools named `classifyFile` and `splitFile`. She needs a LlamaParse account to use it.